During testing, Kwame notices that his Model Context Protocol (MCP) server happily runs a request whose header says `Mcp-Name: get_weather` while the JSON body asks for a different tool. His code simply ignores the headers and trusts the body.

SEP-2243, created 2026-02-04 for MCP's Streamable HTTP transport, forbids that leniency. A server that processes the request body MUST reject any request in which header values, such as `Mcp-Method` or `Mcp-Name`, differ from the values in the body. The obligation is not limited to the MCP server: any network intermediary that processes the message body falls under it as well, so a gateway that parses bodies must perform the same check. Kwame should compare each mirrored header with its body field and refuse mismatches. SEP-2243 is Final and kept as a historical record; the current MCP specification is the authority.